For a board game publisher, a developer wrote a loop around an agent that drafts rulebooks: generate, check, request fixes, repeat. She is still patching the exit logic, since some drafts never pass and editors sometimes cancel a job midway.

Claude Managed Agents (beta) supplies this loop once a session has an outcome, which is a description of the finished work plus a rubric, sent as a `user.define_outcome` event. The harness that runs the session then cycles through iterate, grade and revise, with a separate grader scoring every iteration.

Three conditions end the cycle. The artifact meets the rubric, the loop hits `max_iterations`, or the work is interrupted. A rulebook that never passes is therefore bounded by `max_iterations`, an optional integer on the event that defaults to 3 and can go up to 20, and a cancelled job ends through interruption.